**`import com.anthropic.core.*` isn't picking up `StreamResponse`**

*Experienced with Java, new to Claude's SDK. I heard `StreamResponse` is a core type, so I wildcarded the core package, and the symbol still won't resolve.*

It is under core, but one level down. The Claude API Java SDK places `StreamResponse` in the `http` subpackage, which makes its fully qualified name `com.anthropic.core.http.StreamResponse`. Your wildcard covers only the classes directly inside `com.anthropic.core`, such as `JsonValue` and `JsonField`, because Java wildcards don't include subpackages. Add an explicit import with the `http` segment:

```java
import com.anthropic.core.http.StreamResponse;
```